A user who wants to drop a regulator from a regulatory-legal profile is offered something short of removal. The regulator's feed can leave the active digest while staying in the archive, which is done by marking the regulator `[Monitor only]`. The offer follows from a rule that Claude must never delete any section of the profile, one of the guardrails in the `/regulatory-legal:customize` skill of Anthropic's claude-for-legal repository.